**Our on-call channel gets an alert for every Enterprise Frontier Safeguards status event, and last night three came in for the same customer. Three separate changes?**

Not necessarily. Events and changes don't map one to one. On Claude Platform, a single change to a customer's Enterprise Frontier Safeguards (EFS) status can yield several `user_profile.program_status_updated` events, each with a different top-level `id`, so comparing event IDs won't reveal that they belong together. It also works the other way: an event can arrive while `programs.efs`, the EFS status field on the user profile (`Programs.Efs` in C# and Go), shows no visible difference.

To quiet the channel, retrieve the profile named in `data.user_profile_id` with `GET /v1/user_profiles/{id}`, compare `programs.efs` with what you last stored, and alert only on an actual difference.